A recruiting agency's script got `registration_pending` while creating an interview-prep plugin, resent the create, and hit `409 plugin_name_taken`. The first error from the Plugins API on Claude Platform meant the files were stored but their skills were not fully registered with claude.ai. Uploading the same files again is right, but the form depends on which endpoint failed.

After Create a plugin, the plugin already exists. The script should upload the files as a version of the plugin named in `details.plugin_id`.

After Create a version, the version was stored as `details.plugin_version_id`. The script sends the same request again, first waiting out any `retry-after` header.

In both cases this upload goes ahead even if the response carried `x-should-retry: false` and even if the first version's content scan is still `processing`. When it succeeds, the script continues with the version in that new response.